How much `compliance_configuration_restricted` blocks depends on its cause. This `403` code from the Claude Tag API (beta, Claude Enterprise organizations only) has two. With a customer-managed encryption key (CMEK), the API can refuse some requests. With a restricted compliance configuration, such as zero data retention, it refuses every `POST`. The next step is identical whichever cause applies: ask the Anthropic account team what the organization can change.